Keys supplied in `tags` must match the name of one of the organization's project tag keys exactly in the Claude API's beta, including letter case. A name that differs only in capitalization does not count as a match. When a key fails this check, the error has HTTP status 400, the code `unknown_tag_key` and a `details` object of type `BetaUnknownTagKeyErrorDetails`.

```
error_code: "unknown_tag_key"
```